Someone on a team building a podcast show-notes generator has heard that their app can skip the usual publishing checks, because Anthropic invoices the company for its API usage. He crosses out the whole launch checklist. The app is meant to let podcast networks link their organizations and be billed for Claude requests.

One item must go back on the list. For a Linked billing app, part of the Claude Platform OAuth beta, invoiced billing (invoices from Anthropic, no prepaid credits) removes the review, the domain proof, the homepage requirement, and the redirect URI rule. It doesn't remove client authentication, which has to be set up for the app before it can be published. The order is to set up client authentication, then click **Publish app** in the Claude Console, and click **Publish app** once more in the dialog box.